Pipeline Architect is one of the two specialist agents in the Pixeltable plugin, which is listed in the Claude marketplace. It designs Pixeltable schemas for multimodal machine learning (ML) pipelines. In doing so it maps out the tables, views, computed columns, indexes, and user-defined functions (UDFs) of the design. The plugin's other agent is the Debugger.